A mutual commercial non-disclosure agreement can carry obligations unrelated to secrecy. The list includes non-competes and non-solicits, exclusivity, standstills, IP assignments, licensing grants, most-favored-nation (MFN) clauses, a right of first refusal (ROFR), and arbitration or jurisdiction terms whose reach goes far beyond disputes about confidentiality. This catalogue of hidden provisions comes from the scope check of the `nda-review` skill in Anthropic's claude-for-legal commercial-legal plugin.